**Q: I remember seeing that Cogent resolves security threats 97% faster with Claude. Have I got the number right, and whose claim is it?**

Yes, 97% is the figure. It comes from a customer story featured on Anthropic's cybersecurity solutions page on claude.com, under the headline "Cogent resolves security threats 97% faster with Claude." The number describes one customer's speed in resolving security threats, as presented by Anthropic in that story. The headline credits Claude in general and does not name a particular model version, so the 97% figure should be quoted as Cogent's result with Claude.